`Agent` and `ExitPlanMode` are the two tools that Claude Code removes from subagents conditionally. A subagent loses `Agent`, the tool for spawning subagents, when it is at the depth limit; in a fork, the tool stays listed but returns an error instead of spawning. A subagent loses `ExitPlanMode` unless its `permissionMode` is `plan`. Both conditions apply wherever the subagent runs, foreground or background, and even when the tool is listed in the `tools` field.